**Q: I assumed stateless MCP was an additive update that slots into the existing protocol version. Is that right?**

That assumption is mistaken. SEP-2575, "Make MCP Stateless" (created 2025-06-18, status Final), does try to preserve existing functionality and use cases, but it describes itself as a fundamental, backward-incompatible change. Among other things, it removes the `initialize` handshake that previously established session state between client and server. For that reason it requires a new version of the Model Context Protocol. Both clients and servers should be able to handle the change in versions appropriately, and a server may support old and new clients side by side. For authoritative requirements, use the current MCP specification and its changelog, since the SEP is a historical record.